The elasticsearch-esql skill is the part of the Elastic plugin for Claude that writes and runs queries in ES|QL, short for Elasticsearch Query Language. It works in three steps: it discovers the schema, it chooses commands that the cluster's version supports, and it executes the queries through the elastic CLI, the command-line tool.